**Where your team's responses sit, and how long files last**

Your team's responses to Safety Cases are beyond the reach of Anthropic's roles for writing, changing, or deleting. In an Enterprise Frontier Safeguards (EFS, in beta) customer-owned bucket on Claude Platform, those responses live under `review-responses/`. They still expire after their set number of days, as do Anthropic's files, because the setup file's lifecycle rules cover them all. The Safety Case files that Anthropic writes go under `review-cases/`, `review-summaries/`, and `review-notices/`, and its Transcripts go under `transcripts/`.